Marco, an operations analyst, has a Cowork task that runs on a schedule overnight. Some mornings he used to find it paused on a question about permission, with nothing finished. One morning he found it complete but missing a step.

In third-party (3P) deployments, Claude Desktop v18.57950.1 (2026-12-08) changed scheduled Cowork tasks in exactly this respect. A permission request with no answer is declined after two hours. Claude then finishes the task without that step and without later steps that need the person's approval. Before that release, the task waited until the person answered. For Marco, a finished overnight run may therefore lack the declined step and any later ones that needed his approval. To have a step included, he needs to answer its request within the two hours.